**Q: I want teammates to kick off our standard call-prep prompt by typing a shortcut. In a Claude Enterprise plugin, that's a skill, right?**

What you describe is a command. A command is a saved prompt that a member runs by typing `/` followed by the command's name, so the member decides when it runs.

A skill works differently: it consists of instructions and files that Claude loads when a task calls for it. An account-research skill, for example, gets loaded when the work at hand needs it.

The third component people confuse with these is the agent, a helper assistant with its own instructions, to which Claude can hand part of a task. A single Claude Enterprise plugin can contain all three.